**Rivet SDK skill: how to use the sample repos**

The Rivet SDK skill in the partner-built Zoom plugin for Claude advises treating the Zoom Rivet sample repositories as patterns, not as a strict source of truth. It also recommends re-checking the TypeDoc and the changelog before each release. The skill's own validation of the samples found drift in documentation paths, environment variable names and ports.